**Deployment fails even though the admin role is switched on**

A systems engineer activates his admin role for the afternoon, as his company's setup requires, and tries to roll out Claude for Outlook, the add-in that brings Claude into Outlook. The deployment fails.

His organization uses Microsoft Entra Privileged Identity Management (PIM) for admin roles. The Integrated apps page in the Microsoft 365 Admin Center does not recognize roles activated through PIM, so deployment from that page fails. This is a known Microsoft issue with tracking ID 11126536.

The workaround is to deploy from an admin account that has the required role assigned as permanently active rather than PIM-eligible. Meanwhile, individual users can still install the add-in themselves from its Microsoft AppSource listing, provided they have the My Marketplace Apps user role in Exchange Online.